**"Works locally but not in production"**

"Works locally but not in production" is a deployment entry in the Team Chat troubleshooting guide of the partner-built Zoom plugin (anthropics/knowledge-work-plugins). It names four common causes for a Zoom Team Chat app: environment variables that are not set, HTTP used instead of HTTPS, port binding issues, and the wrong `.env` file being loaded. The variables can be checked from the shell:

```bash
echo $ZOOM_CLIENT_ID
echo $ZOOM_CLIENT_SECRET
echo $ZOOM_BOT_JID
```

For port binding, the app takes its port from the environment:

```javascript
const PORT = process.env.PORT || 4000;
```